A language-tutoring app's Python backend runs on Cloud Run, and its developer wants the Claude client to sign in with the service's Google identity.

Workload Identity Federation (WIF) exchanges a Google-signed identity token for a short-lived Claude API access token. Once the issuer, service account and federation rule exist at Anthropic, the Python SDK takes `WorkloadIdentityCredentials` and handles exchange and refresh:

```python
import os
import anthropic
import google.auth.transport.requests
import google.oauth2.id_token
from anthropic import WorkloadIdentityCredentials


def fetch_google_identity_token() -> str:
    request = google.auth.transport.requests.Request()
    return google.oauth2.id_token.fetch_id_token(request, "https://api.anthropic.com")


client = anthropic.Anthropic(
    credentials=WorkloadIdentityCredentials(
        identity_token_provider=fetch_google_identity_token,
        federation_rule_id=os.environ["ANTHROPIC_FEDERATION_RULE_ID"],
        organization_id=os.environ["ANTHROPIC_ORGANIZATION_ID"],
        service_account_id=os.environ["ANTHROPIC_SERVICE_ACCOUNT_ID"],
        workspace_id=os.environ.get("ANTHROPIC_WORKSPACE_ID"),
    ),
)

message = client.messages.create(
    model="claude-opus-5-6",
    max_tokens=1024,
    messages=[{"role": "user", "content": "Hello from Cloud Run"}],
)
```

The `identity_token_provider` argument receives the function itself, so the SDK can call it again for a fresh token. The four IDs come from environment variables. After construction, `client.messages.create(...)` is called as usual.